**Giving students a study map of the course**

Students can benefit from seeing how course topics build on each other, and a teacher who planned the syllabus with a prerequisite graph already has that picture. To pass it along, the teacher asks Claude to make an artifact out of the dependency view it drew in the chat. Sharing options vary by Claude plan, which determines both if and how the artifact can reach students.